**`databricks-apps`**

The `databricks-apps` skill belongs to the Databricks plugin for Claude and is for building apps on the Databricks Apps platform. Its description says to use it when asked to create data apps, analytics tools, or custom interactive visualizations. It also draws a boundary: a plain "create a dashboard" request is taken to mean managed AI/BI (Lakeview).